In the Anthropic Python SDK, `client.files.upload()` takes its content through `file`, which accepts three forms for a Claude Files API upload. The first is a `(filename, content, content_type)` tuple. The second is an open binary file object. The third is a `pathlib.Path` or any other `PathLike`, which the SDK reads for you and which is async-safe with `AsyncAnthropic`. `client.files` needs SDK 0.124.0 or later.

```python
client.files.upload(file=("photo.png", open("photo.png", "rb"), "image/png"))
client.files.upload(file=open("photo.png", "rb"))
client.files.upload(file=Path("photo.png"))
```